**Files API versus base64 for PDFs**

The Files API lets you upload a PDF and then point to it by `file_id` in Messages API requests to Claude. Prefer it to base64 in two cases: the document will be used repeatedly, or you want to avoid encoding overhead. A base64 source instead places the encoded PDF data in the request itself. Platform rules limit the choice. Amazon Bedrock (including bedrock-runtime) and Google-managed Claude Models on Google Cloud accept base64 sources only, and Microsoft Foundry needs a Hosted on Anthropic deployment for `file_id` sources.